After a month of prototyping a newsletter-drafting bot, a developer has lost count of her test runs. She wants a housekeeping script that shows what exists, removes the throwaway runs, and files away the finished ones.

Those runs are sessions in Claude Managed Agents, and the TypeScript SDK has a method for each job under the beta namespace `client.beta.sessions`. The `list()` method returns sessions and can be called with no arguments. Both `delete` and `archive` take the session's ID.

```typescript
// List sessions
const sessions = await client.beta.sessions.list();

// Delete a session
await client.beta.sessions.delete("sesn_011CZxAbc123Def456");

// Archive a session
await client.beta.sessions.archive("sesn_011CZxAbc123Def456");
```

The ID shown is an example, and her script picks one action per session. She archives only runs that she has finished with, because an archived session can refuse events sent later with `client.beta.sessions.events.send`, and retrying doesn't change that answer.